A developer working in Claude Code can start a design from inside that tool, whether on desktop or in the terminal. One way is simply to describe an idea and ask Claude to turn it into a design. The other is a slash command that creates a new design in Claude Design, the artifact template for visual work:

```
/design
```